A developer at a small travel startup is building an itinerary assistant. She has started sketching a plan to rent servers, harden them and run the agent's shell commands there, because she assumes that running things herself is always safer.

Claude Managed Agents, which is in beta, offers two places for an agent's tools to run: a cloud sandbox or a self-hosted sandbox. The choice decides who secures the sandbox. Anthropic secures a cloud environment, while with a self-hosted sandbox the developer is responsible for isolation and hardening.

The recommended choice is cloud, unless tools must run on infrastructure that you control. Nothing in the itinerary assistant has to run on her own machines, so she should drop the server plan and use a cloud environment.